The session create call in Claude Managed Agents (endpoint `/v1/sessions`) treats its `initial_events` array, the events sent along at creation, as a single unit. The session comes into existence only if every event in the array passes validation. When any one entry fails, the platform rejects the whole request, and the valid entries beside it do not produce a session either. A session is a stateful interaction with a pre-created agent, so a rejected call means that no such interaction exists yet.